# FAQ: reading a plugin's version history in the Claude Enterprise Plugins API

The Plugins API is available to Claude Enterprise organizations only and uses an Enterprise Admin API key.

**Can a version change after it is uploaded?**
No. A plugin version is a frozen copy of the plugin's files from a single upload.

**What does a version tell me?**
It repeats the fields that a plugin reports for its served version, but with values for that version: `display_name`, `description`, `manifest_version`, `content_scan`, `components` and `reach`. It adds two more. `release_notes` holds the text sent with the upload, which claude.ai displays in its version history, and `created_by` identifies the uploader.

**How do I see every version, and in what order?**
Call `GET /v1/organizations/plugins/{plugin_id}/versions` with the `read:plugins` scope. Results are sorted by `created_at`, newest first, so the top item matches the plugin's `latest_version_id`. The `limit` parameter accepts 1 to 1,000.

**Do I have to write paging code in Python?**
No. Looping over the result in the Python SDK requests further pages when they are needed:

```python
import anthropic

client = anthropic.Anthropic()

versions = client.organization.plugins.versions.list(
    "plugin_01Hq3vX8kZcN2mB7pR4tY9wL", limit=50
)

for version in versions:
    print(f"{version.id}: {version.manifest_version}")
```

**Can I look up a version by its manifest version, such as `1.5.0`?**
Not in the `{version}` path segment. A value without the `pluginver_` prefix gets `400`. The one exception is the literal `latest`, on endpoints that accept it: `GET /v1/organizations/plugins/{plugin_id}/versions/{version}` does, and the `/content` download endpoint does not.

**Why would a well-formed ID return `404`?**
The value has the `pluginver_` prefix but names no version of the plugin in the path.